**Entrypoint versus recommended file in the Zoom plugin's Contact Center Web skill**

For the Contact Center Web skill of the partner-built Zoom plugin for Claude, the entrypoint is `SKILL.md`. The skill also has a preflight checklist to run before deep debugging, which is recommended as an operational convention but is not required as a skill file. That checklist is `RUNBOOK.md`, the Contact Center Web 5-Minute Preflight Runbook, found in Anthropic's knowledge-work-plugins GitHub repository, and it describes itself in those terms.